**Demo GIF recording in Claude Code's Chrome integration**

Claude Code's Chrome integration, which operates your browser through the Claude in Chrome extension, can record a series of browser interactions and save it as a GIF file for sharing:

```text
Record a GIF showing how to complete the checkout flow, from adding
an item to the cart through to the confirmation page.
```

Account details shown on logged-in pages can appear in the recording, so review the GIF before it goes outside your team. The integration needs a Pro, Max, Ultra, Team, or Enterprise plan, a `/login` sign-in, and extension version 1.0.36 or later.